**Q: We supply Claude Code's managed settings through a `policyHelper`. I figured `parentSettingsBehavior: "merge"` would pull in our Claude Desktop policy, but the warning persists. Why?**

Merging doesn't work with a helper. When a `policyHelper` supplies the device's Claude Code managed settings, Claude Code never merges Claude Desktop's values with the helper's output. Instead, take the limits that the Code session message or the `main.log` warning names and add them to what the helper returns. Consider the reach before you do: everything the helper returns also applies to Claude Code in the terminal and in IDEs on that device. If the helper returns every limit and the message still appears, update to Claude Desktop 19.56994.0 or later.